Amara's dashboard has a panel titled "What this agent can use", filled from the TypeScript Agent SDK's list of built-in tool names, `BUILTIN_TOOL_NAMES`. It shows `TodoWrite`, which the session doesn't have, and omits the MCP tools.

Finding a name in `BUILTIN_TOOL_NAMES` doesn't tell you the session has that tool: `TodoWrite` is listed even though it's disabled by default. To see which tools a session has, read the `tools` array of its `SDKSystemMessage`. That array includes MCP tools and lists the Agent tool as `Task`, so map each name through `LEGACY_TOOL_NAME_ALIASES`, which maps earlier names to current ones, before comparing it with `BUILTIN_TOOL_NAMES`. Both constants are alpha and require Agent SDK v0.3.301 or later.

```typescript
import {
  BUILTIN_TOOL_NAMES,
  LEGACY_TOOL_NAME_ALIASES,
} from "@anthropic-ai/claude-agent-sdk";

function listedBuiltins(tools: string[]): string[] {
  return tools
    .map((n) =>
      Object.hasOwn(LEGACY_TOOL_NAME_ALIASES, n) ? LEGACY_TOOL_NAME_ALIASES[n] : n
    )
    .filter((n) => (BUILTIN_TOOL_NAMES as readonly string[]).includes(n));
}
```